Someone who wants a specific adjustment to their AI practice could add a verification step to a task, put a standing-context setup in place, insert a checkpoint, or begin telling the AI the goal as well as the format. These four options are the examples given in the last exercise of the AI Capabilities and Limitations course from Claude Academy, which asks for just one change on one task that week.